**Making repeat `ant apply` runs update existing resources**

Suppose you created a Claude Platform agent from a repository file on your laptop, using the `ant apply` command that arrived in version 1.30.0 of the `ant` CLI. Now a CI job will run the command again, and it should change that agent, not produce a second one. The way to get this result is to commit the lockfile that the first run wrote, which lets subsequent local and CI runs target the resources that already exist. The file is named `claude-lock.json`.